"Which credential goes where?" asks a contractor wiring up a shell script for a bakery franchise. She has several keys in the team's vault and wants to read how Claude is set up for one of the franchise's linked Claude Enterprise organizations.

The call she needs is the Compliance API's effective organization settings endpoint. It takes a Compliance Access Key (`sk-ant-api01-...`) in the `x-api-key` header, plus the header `anthropic-version: 2026-10-21`:

```bash
curl --fail-with-body -sS \
  "https://api.anthropic.com/v1/compliance/organizations/91012d09-e48b-438e-a489-1bebfd8fa6f9/settings" \
  -H "x-api-key: $ANTHROPIC_COMPLIANCE_ACCESS_KEY" \
  -H "anthropic-version: 2026-10-21"
```

The UUID in the path identifies the linked organization, so she substitutes her own. The key must carry the `read:compliance_org_data` scope. If it lacks that scope, the response is 403 Forbidden. An Admin API key (`sk-ant-admin01-...`) from the same vault would also get 403, because only Compliance Access Keys are accepted.